Monday's tidy-up script at a property-listing writer triggers forty failure alerts. The alerting rule fires whenever an agent conversation ends, and the script had just put away forty old ones.

In Claude Managed Agents (beta, header `managed-agents-2026-04-01`), a session reaches the `terminated` status for one of two reasons: it hit an unrecoverable error, or it was archived. The forty sessions were archived, so their status was expected. The developer can record which sessions the script archives and alert only on the other `terminated` ones.

The reverse mistake is also possible. `terminated` never signals success, because a session that completes its work goes `idle`. A counter of finished listings based on `terminated` would count errors and archived sessions. `idle` needs care as well, since it also covers an agent waiting for input or a workflow run that is still open.